`.claude/skills/steward/SKILL.md`, placed in a repository's top folder, holds instructions for Claude Code watches, the ongoing pull request work started by `/ship` or `/steward`. Use it to tell Claude which checks matter and how to run the tests. PR Steward, the agent that an organization sets up, reads the same file. Claude can skip a line that installs or downloads something, and the file doesn't alter what Claude Code blocks during a watch. Adding or editing it yourself while a watch runs ends that watch.